While reviewing how a search plugin presents its results, Tomás, a technical writer, sees lines that begin with tilde-marked words instead of product names. He considers filing a bug report about placeholders that were never filled in.

No bug is involved. The Enterprise Search plugin in anthropics/knowledge-work-plugins uses `~~category` references extensively as source labels in its search output, for example `~~chat:` and `~~email:`. The plugin's README shows them this way:

```
~~chat: #engineering thread from Tuesday with the decision
~~email: Follow-up email from Sarah with the spec
```

The plugin's CONNECTORS.md file calls these labels intentional. Each is a dynamic category marker that resolves to whatever tool is connected, so `~~chat:` points to Slack for a user who connected Slack and to Microsoft Teams for one who connected Teams. Tomás can leave the labels as they are.